**Test plan: checking system-role placement before a Claude API call**

*Scope.* A Python service that uses the Anthropic SDK sometimes inserts a mid-conversation system message, which is a `{"role": "system", ...}` entry in `messages` that carries an operator instruction. This plan covers a local check that runs before `client.messages.create`. Each case lists the roles in order.

| # | Sequence | Expected | Reason |
|---|---|---|---|
| 1 | system, user | Reject | The entry cannot be `messages[0]`. |
| 2 | user, system | Accept | It follows a user turn and ends the list. |
| 3 | user, system, assistant, user | Accept | An `assistant` turn comes right after it. |
| 4 | user, system, user | Reject | A user turn cannot come directly after it. |
| 5 | user, assistant (plain text), system | Reject | The `assistant` turn does not end in server-tool use. |
| 6 | user, assistant (ends in server-tool use), system | Accept | This is the only kind of `assistant` message it may follow. |

*Rules behind the table.* Looking backward, the preceding entry must be a user message or an `assistant` message ending in server-tool use. Looking forward, the system entry must be last or be followed by an `assistant` turn.

*Repair for case 1.* A prompt meant to hold from the start moves to the top-level parameter, for example `system="You are a helpful coding assistant. Always provide examples in Python."`.

*Limit of the check.* Correct placement does not make the request valid on every model, because the feature is model-gated. Add one live test that sends case 2 with the production model. A 400 reading `role 'system' is not supported on this model` means that the chosen model lacks mid-conversation system messages, and reordering the list will not help.